Two proxy messages, `DNS lookup failed` and `upstream connection failed`, share one diagnosis on an MCP tunnel in Claude Enterprise. Work from the proxy's pod or container, and check three things there: the host and port in the route, DNS, and any firewall or network policy. On Helm with the chart's egress policy on, also confirm that `networkPolicy.egress.mcpServers` lists the server. If that list is empty, add your other servers too, since the first entry ends the default rule that allows all pods in the release's namespace.